"We need security tools embedded directly in the AI's generation process, plus verification systems to audit code in the chain of thought." The need behind that statement is an expected rise in AI-written code from less experienced engineers as building software becomes more accessible, and the open question of how to keep such code secure. The prediction and the proposal both come from Semgrep co-founder Drew Dennison, quoted in Anthropic's case study of the company.